Soil-moisture readings for a farm management app come from field sensors that take minutes to report. The developer exposed the polling code as a tool that the app runs for its agent, but her event loop blocks until the sensors answer and reads nothing else meanwhile.

Her session in Claude Managed Agents (beta, header `managed-agents-2026-04-01`) has async tools on, so the agent can keep working and responding while calls run. The client should follow three steps for a custom tool:

1. When an `agent.custom_tool_use` event arrives and the call is allowed, start the tool.
2. Keep reading the event stream while the tool runs.
3. Send a `user.custom_tool_result` event when the tool completes.

The result can be sent while the session is `running`. A call whose `evaluated_permission` is `ask` is different: it needs a `user.tool_confirmation` before the result.